Tunnel archiving is the operation that invalidates an MCP tunnel's token and detaches its domain. On Claude Platform, where MCP tunnels are in research preview, it appears in two procedures: responding to a suspected breach and tearing down a tunnel that is no longer needed. An operator archives from the **MCP tunnels** list in the Claude Console. The breach-response procedure additionally permits archiving over the API. Claude Enterprise has separate steps for compromised tunnels and for tunnel removal.